**A weekly digest of what happened in the organization**

The lead engineer of a board of trivia apps wants a weekly message summarizing activity in the company's Claude Console organization. A developer volunteers to write the script and asks what credential to request, from whom, and when.

The script reads the Activity Feed, the organization's activity records, through the Compliance API. In a Claude Console organization, a Console Admin API key can do this. Such keys manage the whole organization, and only admins create them, so the developer has to ask an admin.

Timing matters as well. The key that can read activity records is one created after the Compliance API is turned on. The request to the admin lists two steps in order: confirm that the Compliance API is on, then create the Console Admin API key for the script.